`IZoomVideoSDKRawDataPipeDelegate` is the Zoom Video SDK interface that an app derives from in order to receive raw screen-share frames. The Windows screen-share subscription guide in the Zoom plugin's video-sdk skill (`partner-built/zoom-plugin` in the anthropics/knowledge-work-plugins repository) implements it in a class that overrides two methods. `onRawDataFrameReceived(YUVRawDataI420* data)` is handed each frame, and `onRawDataStatusChanged(RawDataStatus status)` is told when the raw stream starts or stops.

```cpp
class ShareRawDataDelegate : public IZoomVideoSDKRawDataPipeDelegate {
public:
    void onRawDataFrameReceived(YUVRawDataI420* data) override {
        // handle a frame
    }
    void onRawDataStatusChanged(RawDataStatus status) override {
        // handle a status change
    }
};
```